**Briefing: the Form.io plugin in the Claude marketplace**

*What it is.* Form.io is a plugin listed in the Claude marketplace. It bundles the Form.io MCP server with a skill library. According to the listing, the library covers every endpoint in the Form.io API and also gives form JSON schema guidance for generating and editing Form.io forms and resources.

*The server.* The plugin's MCP server is listed under the name Formio MCP, and it runs on the user's own computer.

*The skills.* Six named skills are included, and their names show how the library is divided:

- formio-actions
- formio-angular
- formio-angular-form
- formio-angular-resources
- formio-api
- formio-application

Three of them carry "angular" in their names and deal with the Angular framework. The remaining three concern Form.io actions, the Form.io API and whole applications.

*The default entry point.* For a request of the "build me an app" kind, formio-application is the default orchestrator. It handles two situations. Given a plain-language idea, it builds a new application backed by a Form.io project. Given an app that already exists, it extends that app with a new feature.

*Summary.* The Form.io plugin pairs one locally running MCP server with a library of skills, and formio-application is the skill that takes an idea described in ordinary words and builds an application on a Form.io project from it.